**`BetaRepositoryReadOnlyErrorDetails` and `BetaRepositoryWritableErrorDetails` (Claude Tag API, beta)**

`BetaRepositoryReadOnlyErrorDetails` and `BetaRepositoryWritableErrorDetails` are two error detail objects in Anthropic's beta Claude Tag organization API. The first has the code `repository_read_only` and the second has `repository_writable`. Both carry `repositories`, an array of strings that lists each entry the error concerns, as sent and in the order sent.

```
BetaRepositoryReadOnlyErrorDetails
  error_code: "repository_read_only"
  repositories: array of string

BetaRepositoryWritableErrorDetails
  error_code: "repository_writable"
  repositories: array of string
```